Handing out separate credentials per user or team in Claude for M365 does not require storing them in readable extension attributes, nor does it require your own Entra app registration, since Anthropic's Entra application supports this option. A service you run checks the Microsoft Entra token's audience, issuer, and signature, then responds with that user's `google_client_secret`, `gateway_token`, or other credential. The manifest needs `entra_sso=1` and `bootstrap_url`. This service is a bootstrap endpoint, and the install plugin creates one with:

```text
/claude-for-msft-365-install:bootstrap
```